**Titling a session from a hook, and a field for plugin output styles**

Setting a session's title from a hook became possible in Claude Code 2.1.94, when `UserPromptSubmit` hooks gained `hookSpecificOutput.sessionTitle`. Plugin authors who ship output styles got an addition in that release as well: Claude Code began supporting a frontmatter field for plugin output styles called `keep-coding-instructions`.